**Q: I inherited Python code that calls the Claude Messages API with `thinking={"type": "enabled", "budget_tokens": 10000}`. I hear that's on the way out. What do I change?**

That line is extended thinking, which is deprecated, and its replacement is adaptive thinking. The move takes three changes: delete `budget_tokens`, set the `thinking` type to `"adaptive"`, and select an effort level. The `thinking` argument becomes:

```python
thinking={"type": "adaptive"},
```

Effort takes over as the control for depth and cost. Check first that your model accepts adaptive thinking, since a model that rejects it still needs the budget to think. Some behavior changes with the switch, so review your outputs. On Claude 4.7 and later, the old form returns a 400 error.